**We issue longer-lived tokens from our Idira SWA trust domain, and the Claude Console now reports `jwt_lifetime_too_long`. Do we have to change the trust domain, or is there another way?**

There are two fixes. One is on the Idira Secure Workload Access (SWA) side: reduce the trust domain's `jwt.token_ttl` so that its JWT-SVIDs, the short-lived identity tokens your workload presents, expire sooner. By default Anthropic rejects JWT-SVIDs that last longer than `3600` seconds, so use that value or less. The other is on the Anthropic side: in the Claude Console, raise the maximum lifetime on the Workload Identity Federation issuer.